The proposal-builder skill in Anthropic's Small Business plugin includes the rule "Never guess silently" for Claude when it prices a proposal with information missing. The skill's reasoning is that a number with an invisible assumption behind it is the mechanism by which a profitable job becomes a loss. Claude is directed either to ask the business owner about the missing detail or to write the assumption into the proposal's customer-visible text.